A field-service app guides technicians through multi-day boiler repairs. One tool's definition had to change mid-job, and the open chats on Claude Opus 5.6 now return "bound to a different conversation" 400 errors. These come from the prefix check, which fails when the `system` prompt, `tools`, or messages before a returned thinking block have changed.

The Claude API can drop the failing blocks instead. On every remaining request of each affected conversation, the app sends the beta header `anthropic-beta: thinking-binding-controls-2026-08-01` and puts `block_binding` in the `thinking` field, alongside any `display` setting:

```json
{
  "thinking": {
    "type": "adaptive",
    "block_binding": { "prefix_mismatch_behavior": "drop_block" }
  }
}
```

Those requests then succeed, but without the reasoning that the dropped blocks held. Dropping blocks can raise output tokens, so `"drop_block"` should serve as a stopgap while the app becomes append-only.